**Q: My MCP server only touches local files. Can I cut off its internet?**

Yes, and you should. A local Model Context Protocol (MCP) server that works purely on local files or tools has no need for a network. If it runs in a container, denying access takes a single flag:

```
--network=none
```

No network access is also the default to fall back on when you're unsure: withhold it unless a server demonstrably needs it. For the servers that do need outbound access, know which destinations each is expected to reach.